An engineering manager with a small team must ship a voice agent that handles very different customer scenarios, and he wants to know which model qualities saved another voice company work. Anthropic's case study on Hume AI credits four qualities of Claude. Its reliability in following complex prompts was crucial for Hume's diverse use cases. Its emotional intelligence excelled at interpreting user expressions. Two further qualities, extensive context handling for long conversations and built-in safety features, reduced Hume's development overhead. The case study concludes that this made Claude ideal for powering Hume's voice platform, EVI. For the manager's staffing question, the last two are the ones the case study ties to lower development effort.